An instruction from Anthropic counts as a trigger even when `programs.efs.status` shows nothing wrong for an end customer, because some refusals of zero data retention (ZDR) never appear in that status. Whether prompted by Anthropic or by a scheduled status check, the platform's action is identical. It takes the customer's requests for the models covered by its ZDR terms and shifts them to 30-day retention, which is how ZDR is stopped.